`allowedEgressHosts` set to `[]` in the local configuration file of Claude Desktop on third-party (3P) turns on Claude Code's sandbox for Code sessions with no host allowed.

```json
"allowedEgressHosts": []
```

Versions before Claude Desktop 19.28495.0 ignore this name, so on those versions set `coworkEgressAllowedHosts` instead. The local file can be edited by the device's user. To keep the user from changing the setting, deliver the configuration from a managed source, such as an MDM profile.